The `prepare-poptin-campaign` skill in Email Design & Copy - Automations.app, a Claude marketplace plugin, turns approved email HTML and copy into a Poptin Campaign import package. It does this only after the user opts in. The skill also verifies whether a connected Poptin MCP supports the draft action that was requested.